When a customer completes OAuth for a multi-tenant Zoom Marketplace app, the account may be new or may already have a stored installation. A single SQL statement covers both cases: an `INSERT` into the `zoom_installations` table with `ON CONFLICT (account_id) DO UPDATE`, which overwrites the existing access token, refresh token and expiry. Before that write, the app trades the authorization code for tokens and uses the access token to fetch the account info. The expiry value is calculated like this:

```javascript
new Date(Date.now() + tokens.expires_in * 1000)
```

In the partner-built Zoom plugin's Marketplace Publishing & ISV Guide, this logic is the `handleOAuthCallback` function.